A pastor looking for a clearer introduction to a sermon, or for future ideas, can get such suggestions as AI-powered feedback. The feedback is aimed at improving the sermon rather than repackaging it into other formats, and it is delivered using Claude. This is one of the features of Pulpit AI described in Anthropic's customer case study on the company.